A request with 50 strict tools fits within the limit of 256 on Claude Opus 5.6, but it gets a 400 error on Claude Fable 5.2, where the cap is 20. That cap is one of the lower schema complexity limits that Claude Fable 5.2 applies to structured outputs. The same migration calls for a look at fallback models: a configuration naming `claude-opus-5-5` has to name a target permitted for Claude Fable 5.2 instead.